**Timeline: Where the Kemory Plugin's Hooks Run in a Session**

According to its Claude marketplace listing, the Kemory Plugin delivers persistent cross-session memory via Kemory by combining hooks that keep recall quality improving, a skill for using memory well, and opt-in session capture. Hooks are parts of the plugin that run at set events. Following a session in which a user submits a prompt and a tool gets called shows when each of the six hooks runs.

1. The session starts, and SessionStart runs.
2. The user submits a prompt, and UserPromptSubmit runs.
3. Before a tool call, PreToolUse runs.
4. After that tool call, PostToolUse runs.
5. Claude finishes responding, and Stop runs.
6. The session ends, and SessionEnd runs.

Alongside the hooks, the plugin's `kemory` skill explains how to make good use of Kemory persistent memory. Its guidance is to recall before re-deriving something, to rate whichever memories are used, and to store durable facts as they happen. It also teaches writing each memory in a way that lets semantic search find it again.

A user who wants to know whether Kemory is actually working has the plugin's `/status` command. That command checks credentials and API reachability, and it also checks the capture and context-injection settings. Because session capture in the Kemory Plugin is opt-in, the capture settings are among the items worth noting in what `/status` covers.